**I found the `output-300k-2026-03-24` header in a colleague's Sonnet 5 script. Is it specific to that model?**

It covers more than Claude Sonnet 5. This beta header raises the maximum output to 300k tokens on the Message Batches API for nine models:

- **Opus:** Claude Opus 5.5, Claude Opus 5, Claude Opus 4.8, Claude Opus 4.7, Claude Opus 4.6
- **Sonnet:** Claude Sonnet 5.5, Claude Sonnet 5, Claude Sonnet 4.6
- **Haiku:** Claude Haiku 5.5

The feature is a beta, and the 300k figure applies to batch requests. The synchronous Messages API has its own maximum, which for Claude Sonnet 5 and Claude Haiku 5.5 is 128K tokens.